To produce a final deck, one Rakuten employee regularly ran several agents in parallel, assigning market research to one and data analysis to another. The employee also went through what long-running agents had generated overnight, gave concrete feedback in real time and pulled the results together. This example of leading agents as a strong leader would guide a team was offered by Yusuke Kaji, General Manager of AI for Business at Rakuten, while discussing Claude Managed Agents with Anthropic.